**Choosing a TypeScript client package for each cloud platform**

Claude can be reached from TypeScript through several platforms, and each has its own npm package and client class. Start by identifying the platform on which your application will call Claude, then install the matching package.

| Platform | Package | Client class | Status note |
|---|---|---|---|
| Amazon Bedrock, `bedrock-mantle` endpoint | `@anthropic-ai/bedrock-sdk` | `AnthropicBedrockMantle` | |
| Amazon Bedrock, `InvokeModel` API on `bedrock-runtime` | `@anthropic-ai/bedrock-sdk` | `AnthropicBedrock` | |
| Claude Platform on AWS | `@anthropic-ai/aws-sdk` | `AnthropicAws` | Beta |
| Claude Models on Google Cloud (Google managed) | `@anthropic-ai/vertex-sdk` | `AnthropicVertex` | |
| Claude Models on Google Cloud (Anthropic managed) | `@anthropic-ai/google-cloud-sdk` | `AnthropicGoogleCloud` | Beta |
| Microsoft Foundry | `@anthropic-ai/foundry-sdk` | `AnthropicFoundry` | |

If you use Amazon Bedrock, one package covers both endpoints, so the endpoint decides the class. Claude Platform on AWS is a separate entry with a package of its own.

On Google Cloud, the deciding question is who manages the offering. The Google managed offering uses the Vertex package, while the Anthropic managed offering uses the Google Cloud package.

Microsoft Foundry needs no further choice: run `npm install @anthropic-ai/foundry-sdk` and use `AnthropicFoundry`.

Both beta clients take a workspace ID. You can pass `workspaceId` to the constructor of either one. To supply the value from the environment instead, set `ANTHROPIC_AWS_WORKSPACE_ID` for `AnthropicAws` or `ANTHROPIC_GOOGLE_CLOUD_WORKSPACE_ID` for `AnthropicGoogleCloud`.